Kwame runs support operations for a software company and has asked for a script that works with the company's Zoom Virtual Agent knowledge base automatically. The developer wants a list of credentials to request, along with a note on any that will not last.

For Knowledge Base API automation, the virtual-agent skill in the partner-built Zoom plugin lists variables for a Server-to-Server (S2S) OAuth app:

- `ZOOM_ACCOUNT_ID` is the account ID for the S2S OAuth app.
- `ZOOM_CLIENT_ID` is the S2S OAuth client ID.
- `ZOOM_CLIENT_SECRET` is the S2S OAuth client secret.
- `ZOOM_ACCESS_TOKEN` is the runtime bearer token, and it is short-lived.

The note belongs on `ZOOM_ACCESS_TOKEN`, the only one of the four described as short-lived. Kwame can point the developer to the OAuth app in Zoom Marketplace, which is where the app credentials come from.